**Notion integration token works fine in curl against Notion's API. Reusable for the Notion MCP server in Managed Agents?**

No. A Notion integration token, the kind prefixed with `ntn_`, authenticates against Notion's REST API, which is why your curl test passes. It will not work as a vault credential for the Notion MCP server in Claude Managed Agents. The REST API and the hosted MCP server at `mcp.notion.com` use different auth systems, and hosted MCP servers typically require OAuth bearer tokens. Store an OAuth token for the MCP server in the vault (the credential store that you attach to a session) instead. With an invalid credential in the vault, the session still gets created, and a `session.error` event describes the MCP auth failure.